Halfway through booking a meeting room, Gabriel's MCP server discovers that it doesn't know how many people will attend. So far it has simply failed with a message telling the user to start over with more detail.

Elicitation is the better fit. In the Model Context Protocol 2026-07-28 schema, an `ElicitRequest` is a request from the server to elicit additional information from the user via the client. It has two fields: `method`, which is always `"elicitation/create"`, and `params`, of type `ElicitRequestParams`.

That parameter type is a union of two shapes, `ElicitRequestFormParams` and `ElicitRequestURLParams`. The form variant asks for non-sensitive information through a form in the client, which suits a headcount. Gabriel's server supplies a `message` and a `requestedSchema`, and the client answers with an `ElicitResult`.